Two deals reach a marketing-automation company in one week. The first client is an agency that will offer the Claude-powered tool to its own customers. The second wants a product that tags photos automatically, where nobody using it ever types a prompt. The onboarding engineer plans to run both through the usual checklist.

Both deals fall outside it. For Enterprise Frontier Safeguards (EFS), the beta feature on Claude Models on Google Cloud (Google managed) that stores retained prompts and responses in the company's bucket, the standard steps cover a new end customer who uses the platform's product and bucket. When an end customer serves Claude to their own customers, as the agency does, the customer eligibility rules apply. When the people who use the product can't prompt the model, as with photo tagging, the separate rules for those products apply.